**Q: In the initiating-coverage skill's Company 101 pages, charts always go at the end of each heading's text, don't they?**

Not always. In the layout for Company 101 (pages 6-17 of the report assembled in Task 5 of the initiating-coverage skill, from Anthropic's financial-services repository), three headings get a chart right after their first paragraph. Products & Services gets `chart_08_product_portfolio.png`, Industry Overview gets `chart_10_market_size_evolution.png`, and Competitive Landscape gets `chart_16_competitive_positioning.png`. The remaining paragraphs follow. Two of the three then close with a second chart: `chart_11_industry_trends.png` ends Industry Overview, and `chart_17_market_share.png` ends Competitive Landscape. Products & Services has only the one chart.